A supply chain director reviewing open quote rounds wants to know exactly what each supplier's label claims, especially for the ones who have gone quiet.

The supplier-quote-request skill in the Claude for Manufacturing plugin uses six statuses:

- `drafted`: a draft was shown and, as far as the skill knows, not sent.
- `sent`: the buyer said they sent it, on the date they gave.
- `responded`: a bid is ingested at step 11, with its source.
- `declined`: the supplier said in writing that it will not bid, and that statement is cited.
- `no response`: the due date has passed with nothing received.
- `extended`: the buyer gave this supplier a new due date, and both dates are recorded.

For the quiet suppliers, `no response` is the label once the due date passes. It does not mean declined, since `declined` requires the supplier's written refusal.